The operator of a mountain-hut reservation bot wants calendar reminders for every expiring credential behind Claude's connection to his MCP server. He needs the key sizes and lifetimes of the two certificates he is about to make.

For manual provisioning of MCP tunnels on Claude Platform (research preview) with the Anthropic Helm chart, the standard openssl commands create both keys with `-newkey rsa:2048`. The self-signed CA, subject `/CN=mcp-tunnel-ca`, is issued with `-days 3650`. The server certificate, subject `/CN=${TUNNEL_DOMAIN}`, is signed by that CA for 90 days:

```bash
openssl req -newkey rsa:2048 -nodes \
  -keyout data/tls.key -out /tmp/server.csr \
  -subj "/CN=${TUNNEL_DOMAIN}"
openssl x509 -req -in /tmp/server.csr \
  -CA data/ca.crt -CAkey data/ca.key -CAcreateserial \
  -out data/tls.crt -days 90 \
  -extfile data/tls.ext
```

`data/tls.ext` holds the SAN and other extensions. His urgent reminder is the 90-day one, because manual mode has no renewal CronJob.